An offer letter headed to DocuSign has to exist as a real file, so Anthropic's Small Business plugin keeps it as one by default whatever format the owner prefers. This applies the plugin's override rule, which says a genuine external requirement is never optional, and is no exception to it. Job posts and interview guides differ: people usually paste or read them and do not file them, so they come out in the owner's preferred format. The skill concerned is `job-post-builder`, whose Phase 6 does the DocuSign routing.